A Moderate comparative latency rating may be slower than a product team would like. If the team's organization is verified for Claude Mythos 5.2 and sends its requests through the Messages API, it can get output from that model more quickly by accepting premium pricing. Claude Platform calls this option fast mode.